To see which built-in tools an agent called during a Claude Managed Agents session, list the session's events with the beta Claude API endpoint `GET /v1/sessions/{session_id}/events` and look for the type `agent.tool_use`. Each such event names the tool in `name`, holds the call's `input` map, and includes an `id` and a `processed_at` value. A client should treat `evaluated_permission`, `evaluation` and `session_thread_id` as fields that may be missing, because all three are optional on this event.